**Q: A teammate renamed an environment and I can't remember what it used to be called. I assumed the compliance activity feed would show the old and new names. Where are they?**

A: They aren't in that activity. When an environment is renamed, the `environment_updated` activity in the Claude Compliance API (`GET /v1/compliance/activities`) gets a `name` entry in its `updates` array, but the name itself is never recorded, neither the earlier one nor the new one. Descriptions work the same way: a `description` entry tells you the description changed without including its text. The two entries look like this:

```json
[{"type": "name"}, {"type": "description"}]
```

The surrounding activity still gives you the `actor` and the `environment_id`, so you can see who made the change and to which environment.